A participant tells a research nurse that the migraines he had before joining the study have grown worse, and the nurse doubts the study drug is the cause. She asks whether this still counts as something to record. Under the definition that Anthropic's clinical-trial-protocol skill (life-sciences repository) places in subsection 8.3.1, it does. The skill gives the ICH-GCP definition of an adverse event (AE): "Any untoward medical occurrence in a participant administered a pharmaceutical product or medical device, whether or not related to treatment." It includes unfavorable signs, symptoms or disease temporally associated with intervention use. Because a link to treatment is not needed, her doubt does not rule the event out. The skill also states that worsening of a pre-existing condition is an AE, which covers the worsened migraines.